**Kept turns in background compaction**

Kept turns, in background compaction on the Claude Messages API (beta header `compact-2026-09-04`), include the turns that arrive while the summary is being written. Background compaction summarizes earlier messages while the conversation continues, and the new turns stay in the history after the returned compaction block. If the application sends thinking blocks back on a model with the preserved thinking feature, the thinking in those turns remains valid only while the conditions for kept thinking hold.